**Server-managed settings and an LLM gateway rollout**

Server-managed settings for Claude Code can take precedence over a managed settings file in organizations that use both. This matters when the file is what delivers an LLM gateway configuration. Two values from the file can then stop applying: `ANTHROPIC_BASE_URL`, which sends Claude Code's model requests to the gateway, and `apiKeyHelper`, the command that fetches the key used to authenticate to it. The risk exists only where server-managed settings are also in use.